**`prefix_diff.py`: one line, one edit, one code site**

`prefix_diff.py` helps migrate a Claude API harness to preserved thinking, the check on models such as Claude Haiku 5.5 that invalidates `thinking` blocks after a history edit. Given a first-break pair (the requests on either side of a conversation's first break), it prints lines like these:

```
system[0] changed at char 78
messages[0] (user) content[0] (text) changed
messages[2] (user) content[1] (text) removed
```

They report a changed system prompt, a changed opening message and a removed content block. Each line stands for one edit and one site in the harness code.